A podcast producer hosts interviews on Zoom and asks a developer friend for something that turns up at each interview and records it without anyone pressing a button. The meeting-bots guide in the Zoom plugin (anthropics/knowledge-work-plugins) gives a chain of skills for this request:

```text
zoom-rest-api
  -> fetch meeting metadata
  -> mint OBF/ZAK token
meeting-sdk/linux
  -> join as visible participant
  -> StartRawRecording()
  -> subscribe audio/video delegates
  -> write PCM/YUV or send to downstream pipeline
optional zoom-webhooks + zoom-rest-api
  -> receive recording.completed
  -> download Zoom-managed cloud recording assets
```

The REST step comes first, supplying the meeting details and the token the bot joins with. The Linux bot then enters as a visible participant, starts raw recording, and either saves raw PCM audio and YUV video or forwards them. The last stage is optional: it listens for `recording.completed` and downloads the cloud recording that Zoom manages.